The Playwright dev server requirement in the Canopy build plan, part of Anthropic's archived riv2025-long-horizon-coding-agent-demo repository, tells the coding agent that the dev server must be running before Playwright can take any screenshot. The agent starts the server in the background:

```bash
pnpm dev &
```

It then waits until "VITE ready" or "Local: http://localhost:6174" appears, and only after that does it screenshot http://localhost:6174. If Playwright fails to connect, the agent is told to check that the dev server is actually running.